Appointment reminders at a dog-grooming salon are drafted by Claude through a Python script. The developer wanted a custom time limit on requests, accepted the editor's suggestion to `import httpx`, and built the object from that package. It looked fine in review, then broke once real calls went out.

The explanation is the library underneath. From version 1.0 onward, the `anthropic` package (the Anthropic Python SDK for the Claude API) runs on `httpx2` rather than `httpx`. HTTP-layer objects made with the older package, including `httpx.Timeout`, `httpx.Client`, transports and limits, are either rejected or fail at request time. Any such object has to come from `httpx2`, and aliasing the import keeps the familiar name:

```python
import anthropic
import httpx2 as httpx

client = anthropic.Anthropic(
    timeout=httpx.Timeout(60.0, read=5.0, write=10.0, connect=2.0),
)
```